**I'm wiring a Gradle-built Java app to Claude Platform on AWS. What do I depend on, and will it pick up my region by itself?**

Declare two artifacts, the core SDK and the AWS module, then reach the platform through `AwsBackend` (the client is in beta):

```kotlin
implementation("com.anthropic:anthropic-java:3.27.0")
implementation("com.anthropic:anthropic-java-aws:3.27.0")
```

Maven takes the same pair under the group ID `com.anthropic`.

Region discovery isn't automatic. The Java SDK consults the environment only when you call `AwsBackend.fromEnv()`. That call uses the default AWS Region provider chain, so it also checks your AWS config file and EC2 instance metadata. If you don't call it, set the region yourself with `.region()`. Claude Platform on AWS has no default region, so `AwsBackend` fails with an error when it needs one and finds none.